# From extraction to scenarios: the sequence of datapack-builder

Anthropic's financial-services repository on GitHub includes an investment-banking plugin, and its datapack-builder skill gives Claude an ordered workflow for producing a data pack, a standardized Excel workbook for investment committee review. The first four phases run as follows.

**Phase 1: Document Processing and Data Extraction.** Financial statements, operating metrics and market data are pulled from the available materials.

**Phase 2: Data Normalization and Standardization.** Number formats are decided here, before the workbook is built. For every data point Claude is to read the tab name, table title, column header and row label, and to determine the format from that whole context. An uncertain case sends Claude back to the original document, and the default leans toward cleaner formatting ("less is more").

**Phase 3: Build Excel Workbook.** The xlsx skill handles all Excel file manipulation, and its documentation must be read before work proceeds. The workbook receives these tabs:

1. Executive Summary
2. Historical Financials
3. Balance Sheet
4. Cash Flow
5. Operating Metrics
6. Property Performance (if applicable)
7. Market Analysis
8. Investment Highlights

**Phase 4: Scenario Building.** This phase takes place only if projections are included. It covers a Management Case, a risk-adjusted Base Case and a Downside Case. The Downside Case is optional, though the skill recommends it for LBO (leveraged buyout) analysis. As a stress test grounded in the industry's cyclicality and the company's vulnerabilities, it models falling revenue from recession risk or competitive pressure and assumes that margins compress through volume deleverage and pricing pressure. Covenant compliance and liquidity are tested, downside protection is assessed, and the key risks being stressed are documented.